**Q: Total beginner here, about to write my first Model Context Protocol server. There seem to be a few ways for it to talk to a client. Which one do people usually start with?**

Start with the stdio transport. A transport is the channel that carries JSON messages between an MCP client and an MCP server, and stdio is the one most commonly used when you are first developing either a server or a client.

It is popular at this stage because it is straightforward: the client launches your server as a subprocess, and the two exchange messages over standard input and standard output. Keep its one condition in mind: the client and the server have to run on the same machine.